An operator who wants to watch a self-hosted queue or shut a session down works from monitoring or operations tooling, using the organization API key. The calls for those tasks are the queue statistics and stop endpoints of self-hosted Claude Managed Agents, a beta feature under the header `managed-agents-2026-04-01`. Picking up work and keeping the claim alive needs no direct endpoint calls when you use the worker helpers, because they take care of the claim and keep-alive loop themselves.